Friday's launch depends on a mobile game studio translating its last round of interface strings, and the script sends them to the Claude API one at a time, waiting for each reply. At that pace the job misses the build deadline.

Two levers help a job that must finish sooner. Independent tasks can run concurrently, and these strings don't depend on each other. Several items can also be packed into one request, for example all the labels from a single menu.

With concurrency, rate limits become the bound, so adding workers helps only until the job reaches them. Packing changes what the model reads: each string now appears beside others. For that reason the studio checks packed translations on its eval before trusting them, trying each lever alone against the current script and then both together.